A developer building a warehouse inventory assistant on Claude Platform on AWS wants to cap monthly costs for the catch-all space that the organization started with. That space is the default workspace, which every organization has and which cannot be renamed, archived or deleted. The cap she has in mind is a workspace spend limit, a ceiling on one workspace's monthly spending.

For this combination the control does not exist. On Claude Platform on AWS, the default workspace cannot be given a spend limit. The restriction is the same on Claude Models on Google Cloud (Anthropic managed), so moving the assistant to that platform would not make the setting available. Her cost plan on either platform should leave out a spend limit on the default workspace.